Devon, a brand lead at a software firm, has just had Claude write down the steps behind a launch design he approved. He does not want to discover during a deadline week that the saved steps miss something.

What he saved is a skill, a process written down for Claude, here named launch-design-process. A new skill should be tested once, on a launch whose result is already known. Devon starts a new chat in his brand project, the Claude project that holds his brand files and instructions. He names the same launch he just designed and types:

```
/launch-design-process
```

Then he compares the new design with the original. Because both designs cover the same launch, the comparison shows him whether the skill reproduces the process he followed in the first chat.